**Does the event tell me if a control is manual?**

*I'd like to filter attestation events down to manual controls. Is that encoded in `control` somewhere?*

It isn't. On an `org_security_control_attestation_updated` activity in the Compliance API's Activity Feed, `control` is a string identifying the security control that the attestation applies to, for example `oauth_conditional_access` or `directory_sync_enabled`. Treat it as opaque: store and compare it, but don't parse meaning out of it. When an identifier shows up that is not documented, pass it through as is.

The kind of control (automatic, manual, or information-only) is something the Activity Feed does not record, so the activity alone can't drive that filter.